# Decision Guide: Does the Rust SDK for the Claude API Fit Your Project?

Anthropic's Rust SDK for the Claude API is a library for building with Claude in Rust. Three questions help settle whether it suits a given project.

**Does it have the features you need?** Requests and responses are typed. Beyond that, the SDK supports streaming (receiving a response progressively), structured outputs (responses in a defined shape), retries (repeating a failed request), pagination (reading long result lists in pages), and tracing with OpenTelemetry. A project that needs to stream responses and trace its requests with OpenTelemetry, for example, finds both on the supported list.

**Does it work where you reach Claude?** The supported platforms are Microsoft Foundry, Claude Models on Google Cloud (Anthropic managed and Google managed alike), Claude Platform on AWS, Amazon Bedrock, and the Claude API. If your project uses any one of these, the Rust SDK works with it.

**Can you accept breaking changes in minor releases?** The SDK is a public beta. Anthropic states: "Before version 1.0, minor releases may include breaking changes." A team that adopts the beta should expect that an upgrade to a new minor release may call for code edits.

When all three answers are yes, the next action is to install the SDK from crates.io:

```
cargo add anthropic
```